**Q: Planning question: there are 23 client organizations whose credentials our Managed Agents sandboxes use. Can all of them be trusted, and must each client approve it?**

All 23 won't fit, because **Trusted organizations for sandboxes** holds up to 20 organization IDs. The clients approve nothing, and they take no action at all.

For Claude Managed Agents (beta), the setting is on the Security page of the Claude Console, at platform.claude.com/settings/security. A person with the admin role in the organization that runs the sessions enters the ID of each organization that owns a credential. Start a new session afterward, since sandboxes that are already running don't get the change.

Trim the list carefully: malicious sandbox code can send your data to any trusted organization. For clients left off, move the calls out of the sandbox.